**Authentication complete** is the point at which an `access_token` is ready to copy for testing Claude's beta MCP connector in the Messages API. Reaching it means pressing **Continue** through **OAuth Flow Progress**, after choosing **Quick OAuth Flow** and authorizing. That option follows **Open Auth Settings**, shown after **Need to configure authentication?**. Before any of this, the Model Context Protocol (MCP) server's URL has been entered and **Transport type** in the left sidebar has been set to **SSE** or **Streamable HTTP**. All of these controls belong to the MCP inspector.